Mei, a product counsel preparing to approve an AI writing tool for her marketing colleagues, wants a list of the clauses that will be examined so she can tell them what to expect. The steps of the vendor-ai-review skill, part of the ai-governance-legal plugin in Anthropic's claude-for-legal repository, name nine topics for the term-by-term review: training on data, confidentiality of inputs, model changes, output IP, liability, incident notification, human review rights, use restrictions and audit rights. For each term, Claude is told to extract what the vendor's contract actually says and compare it with the position in the `## Vendor AI governance` section of the team's practice profile. Mei can point her colleagues to output IP, which asks who owns AI-generated content, since they will be producing copy with the tool.